**`tool_use_id` and the follow-up request after `view`**

`tool_use_id` ties file contents to the `view` call that asked for them. The Claude Messages API does not run text editor commands, so the application reads the file and sends a new request. It repeats the same `tools` definition, the original user message and Claude's assistant turn, then adds the `tool_result`. In the Anthropic Python SDK:

```python
import anthropic

client = anthropic.Anthropic()

response = client.messages.create(
    model="claude-opus-5-6",
    max_tokens=1024,
    tools=[{"type": "text_editor_20250728", "name": "str_replace_based_edit_tool"}],
    messages=[
        {"role": "user", "content": "There's a syntax error in my primes.py file. Can you help me fix it?"},
        {"role": "assistant", "content": [
            {"type": "text", "text": "I'll help you fix the syntax error in your primes.py file. First, let me take a look at the file to identify the issue."},
            {"type": "tool_use", "id": "toolu_01AbCdEfGhIjKlMnOpQrStU",
             "name": "str_replace_based_edit_tool",
             "input": {"command": "view", "path": "primes.py"}},
        ]},
        {"role": "user", "content": [
            {"type": "tool_result", "tool_use_id": "toolu_01AbCdEfGhIjKlMnOpQrStU",
             "content": "<file contents>"},
        ]},
    ],
)
```